Workarounds are piling up in a travel-itinerary app built on the Claude API. One function uses regular expressions to pull dates and prices out of Claude's prose, another trims old messages from long planning chats, and a third pastes flight lookup results into prompts by hand. The developer wonders how much of this the platform already addresses.

Claude's capabilities on Claude Platform include structured outputs, context management and tools, among others. Those three are the ones to investigate here: structured outputs for the parsing code, context management for the trimming code, and tools for the lookups. The Features overview is where a developer can browse all Claude capabilities and see what else is available. The quickstart suggests exploring it after the Messages API basics, such as multi-turn conversations, system prompts and stop reasons, feel comfortable.